Fatima writes the progress display for a property-management assistant. Her first draft treats every part of Claude's reply that is not text as a tool call, and a reviewer asks whether a third kind of part could turn up.

It can. A Messages API response consists of content blocks: one for each stretch of Claude's text and one of type `tool_use` for each tool call. A Claude Academy lesson recorded in September 2026, with code written for Claude Sonnet 5 (`claude-sonnet-5`), noted that current models can also add thinking blocks. That lesson's Python code for streaming tool calls ignores them, and results may differ on newer models.

Fatima can take the same approach. Her display should react to blocks whose type is `tool_use`, show the chosen tool in plain words, and leave thinking blocks alone.